**Q: If I describe my client's situation to the CoCounsel Legal plugin in Claude, will it tell me what we can sue for and how the law applies?**

Neither task is what it is for. The CoCounsel Legal plugin, which runs Westlaw Deep Research inside Claude, is not meant for identifying causes of action a client could bring, because, in its README's words, "the skill researches what the law says, not whether a given set of facts states a claim." Applying law to a specific fact pattern or scenario is also excluded, since the skill researches legal questions in the abstract and not how the law would resolve your facts. It does suit a general question, such as the elements or defenses of a claim in a jurisdiction.